**Q: I maintain a TypeScript service that calls Claude through Amazon Bedrock, and I'm auditing how old our dependency is. What Bedrock-specific features landed when?**

These four Bedrock additions to the Anthropic TypeScript SDK make good checkpoints:

- **0.51.0 (2025-05-15):** added `skipAuth` on the Bedrock client, which bypasses local auth requirements.
- **0.57.0 (2025-07-21):** brought better edge runtime support for Bedrock.
- **0.82.0 (2026-04-01):** added support for API keys in the Bedrock SDK.
- **0.85.0 (2026-04-07):** created the Bedrock Mantle client.

The two 2026 items are the ones an older install is most likely to lack. API key support dates from 0.82.0 and the Mantle client from 0.85.0, which is also the first release that came after or included all four changes.